**Chat opened from a Cowork session: safe when the project is deleted?**

*Our project owner opened a chat from a Cowork session and wants to keep using it. I'm about to call Delete project in the Compliance API on that Claude Enterprise project, which is in the new projects experience. Will the chat be fine?*

Don't count on it. If the delete removes the Cowork session that the owner opened the chat from, the chat can stop taking messages, and you can't rely on it remaining after the call. The delete response won't name the chat either. Export it beforehand if its content must be kept: find it through List chats with the owner's ID in `user_ids[]` and no `project_ids[]`, then fetch it with Get chat messages.